**Can Terraform bootstrap its own admin access by creating the federation rule that grants `org:admin`?**

No, that step belongs in the Claude Console. The Anthropic Terraform provider can manage federation rules (`anthropic_federation_rule`) on the Claude API when it holds an `org:admin` token, but some changes need the Console even with that scope. Managing a federation rule that grants `org:admin` is one of them.

In practice, set up that rule in the Console. A federation profile that uses it can then serve as the provider's credential for organization resources such as workspaces, service accounts and federation issuers. The admin rule is one example rather than the only Console-only change, so `org:admin` doesn't guarantee that every organization change can be made from Terraform.